Open this page, click here, type this: a fixed set of commands like these is the only means Anthropic's agent has of controlling a user's cloud browser. Behind that limit is a physical-style separation, since the browser has a dedicated cloud virtual machine to itself, apart from the model and apart from the cloud computers the agent works on. This is how Anthropic isolates the browser in Claude Duet.